**Will a public Claude project expose my conversations?**

*I'd like the whole company to use my Claude project, but I assume that making it public means everybody can read what I've typed in it. Right?*

No. On Claude Team and Enterprise plans with public projects enabled, a public project is open to your organization, but your chats inside it are not. Any other member can locate the project by browsing or searching the Team tab in the Projects section, and can use it to begin a chat. Your conversations in that project stay private, and other members of the organization can't reach them unless you manually share them.